**Explaining why other Zoom surfaces were rejected**

A recommendation of one primary Zoom surface, such as the Meeting SDK or Webhooks, is meant to arrive with three companions: a list of the minimum supporting pieces, an explanation of why the alternatives that were turned down are worse for the case at hand, and a concrete plan for next steps to finish. Claude is directed to produce these after it has classified the user's problem. The directions come from steps four to six of the `plan-zoom-product` skill in the partner-built Zoom plugin.